**Why does `--limit` act differently across `ant` CLI lists?**

*Using `ant` with our Claude Enterprise Admin API key: `--limit` cuts off my member list, but on groups it doesn't seem to cap anything. Bug?*

This is the intended behavior. In the `ant` CLI, `--limit` is the total number of results for member and invite lists, but for group and role lists it is the page size. The SDK follows one rule when you iterate: it fetches further pages for you, so `limit` is the page size and not a total. This Python loop visits every member, 20 per page:

```python
client = anthropic.Anthropic()

for user in client.organization.users.list(limit=20):
    print(user.email)
```

To cap the count in SDK code, break out of the loop yourself.